**Choosing a federal feed by subject area**

This guide matches practice areas to entries in the source catalog of reg-feed-watcher, a skill in the regulatory-legal plugin of Anthropic's claude-for-legal repository. Every feed below needs no auth, and the catalog's URLs were verified as of May 2026.

**If the subject is securities,** subscribe to SEC press releases at `https://www.sec.gov/news/pressreleases.rss`; the feed hub is sec.gov/about/rss-feeds. For filings, EDGAR structured-filing feeds at sec.gov/structureddata/rss-feeds update every 10 minutes in business hours. Rules-adopted news typically posts to the Federal Register as well, so deduplicate.

**If the subject is consumer protection or competition,** the FTC feed at `https://www.ftc.gov/feeds/press-release.xml` carries enforcement, rules, blog posts and settlements. The narrower sub-feeds are `press-release-consumer-protection.xml` and `press-release-competition.xml`, and the blog has its own at `ftc.gov/feeds/business-blog.xml`.

**If the subject is sanctions,** do not plan on RSS. OFAC's feed was retired on January 31, 2025, and the catalog marks the entry with a warning. Subscribe by email through GovDelivery (code USTREAS), the supported push channel, or browse the list of designations, general licenses and FAQs at `https://ofac.treasury.gov/recent-actions`.

**If the subject is labor,** use `https://www.dol.gov/rss/releases.xml`, which covers wage/hour, OSHA, OFCCP and EBSA press releases.

**If the subject is telecommunications,** the FCC Daily Digest delivers orders and notices by RSS and email, and ECFS offers feeds for individual dockets.

**If the subject is cybersecurity,** NIST publishes RSS at `https://www.nist.gov/news-events/cybersecurity/rss.xml`. CISA publishes alerts and ICS advisories in several sub-feeds by content type, so confirm the feed URL on its page.